**Checklist, please: a Claude Managed Agents job under `limited` networking has to read a vendor's changelog site. Which settings do I touch?**

Two places need the site.

1. In the environment's `networking` block, add the host to `allowed_hosts`. Without a match, `web_fetch` returns an error result to the agent and `web_search` omits that host's results. The entry also opens the host to the sandbox.
2. On the web tool's `configs` entry in the agent toolset, list the site again in `allowed_domains`.

```json
{
  "networking": {
    "type": "limited",
    "allowed_hosts": ["changelog.example.com"]
  }
}
```

As an alternative to `allowed_domains`, set `blocked_domains` on the tool to shut particular sites out. Leave `web_search` or `web_fetch` at `enabled: false` if the job does not use it.